Oluwaseun administers cloud accounts for a retailer that reaches Claude through Claude Platform on AWS. A teammate handed him a removal command that uses `api.anthropic.com` and an Anthropic key, but what he holds are AWS credentials.

On Claude Platform on AWS, the beta Delete Environment call goes to a regional AWS host and is signed with SigV4, the AWS request-signing scheme, which curl applies through `--aws-sigv4` and `--user`. The session token and the workspace ID travel as headers:

```bash
curl https://aws-external-anthropic.$AWS_REGION.api.aws/v1/environments/$ENVIRONMENT_ID \
    -X DELETE \
    -H 'anthropic-version: 2026-10-21' \
    -H 'anthropic-beta: managed-agents-2026-04-01' \
    --aws-sigv4 "aws:amz:$AWS_REGION:aws-external-anthropic" \
    --user "$AWS_ACCESS_KEY_ID:$AWS_SECRET_ACCESS_KEY" \
    -H "x-amz-security-token: $AWS_SESSION_TOKEN" \
    -H "anthropic-workspace-id: $ANTHROPIC_AWS_WORKSPACE_ID"
```

`$AWS_REGION` appears twice, once in the hostname and once in the signing string, so Oluwaseun exports it a single time along with the other variables.